`session.status_running` indicates that the agent in a Claude Managed Agents (beta) session is actively processing. At the thread level, `session.thread_status_running` marks the moment a thread begins executing, and every session emits it for its primary thread. The idle events are `session.status_idle` and `session.thread_status_idle`. Each one means that input is awaited, and each includes a `stop_reason`.